Tired of being asked for permission, the developer of a photo-archive service writes a five-line loop that says yes whenever her Claude agent stops to ask. She plans to leave it running over a long weekend while the agent renames folders.

That loop should not ship. Her Claude Managed Agents (beta header `managed-agents-2026-04-01`) agent uses the `auto` permission policy, set on the agent toolset in `POST /v1/agents`:

```json
{
  "type": "agent_toolset_20260401",
  "default_config": { "permission_policy": { "type": "auto" } }
}
```

Under `auto`, a tool call can pause and wait for approval, and the pause is answered with `allow` or `deny`. Two rules apply. When nobody is watching the run, paused calls should be answered `deny`. Answering `allow` to every paused call is never the right approach. For the unattended weekend job, her loop should therefore reply `deny` each time a call pauses.